PopHIVE, the Yale School of Public Health data plugin for Claude, draws on several streams of information. According to its Claude marketplace listing, its signals are synthesized from CDC systems, Epic Cosmos, wastewater monitoring and Google Health Trends. The listing ends that list with "and more," so these four named inputs are not the complete set of what PopHIVE uses.